**Does Anthropic have a DPA? How do I get to it?**

Anthropic does have one. DPA is short for Data Processing Addendum, and the instructions for it are in the Claude Help Center at support.claude.com. Go to the "Privacy and legal" collection and open the article "How do I view and sign your Data Processing Addendum (DPA)?", which covers both steps: viewing the addendum and signing it. Business Associate Agreements (BAA) for commercial customers have their own article in the same collection, so pick the article with DPA in its title.